`client.messages.create` is the Anthropic Python SDK call that sends the sentiment and classification requests in the Claude Cookbook's JSON extraction recipe (April 3, 2024). Both examples pass the same four arguments: `model`, set to `claude-haiku-5-5` through the `MODEL_NAME` constant; `max_tokens=4096`; `tools`, the list of tool definitions; and `messages`, holding one user message whose content is the prompt string `query`.

```python
from anthropic import Anthropic

client = Anthropic()
MODEL_NAME = "claude-haiku-5-5"

response = client.messages.create(
    model=MODEL_NAME, max_tokens=4096, tools=tools, messages=[{"role": "user", "content": query}]
)
```